**Changing Claude's effort level partway through a conversation**

*My agent has been running on the Claude Messages API for a while, and the task has just changed in difficulty. Is there a way to switch the effort level from a particular point in the history?*

There is, in beta. A message with `role: "system"` in the `messages` array can carry `output_config.effort`, which changes the effort level partway through the conversation. The capability is called per-message effort.

The message doesn't need any instruction text. A system message with empty `content` that sets nothing but `output_config.effort` can follow any turn, and it goes after everything you have already sent. If it sits next to a system message that has content, the stricter placement rule for content applies.